`addMembersToSharedLineGroup`, `deleteMembersOfSLG` and `deleteAMemberSLG` are the Zoom Phone API operations for the membership of a shared line group (SLG). The first adds members and the second unassigns members, both on the group's `/members` path. The third unassigns a single member identified by `memberId`. The partner-built Zoom plugin in anthropics/knowledge-work-plugins lists them as:

```
POST   /phone/shared_line_groups/{slgId}/members              addMembersToSharedLineGroup
DELETE /phone/shared_line_groups/{slgId}/members              deleteMembersOfSLG
DELETE /phone/shared_line_groups/{slgId}/members/{memberId}   deleteAMemberSLG
```